Agreeing to a first sales email does not authorize the follow-up messages behind it; those need their own confirmation, and without it they remain drafts. Each batch that goes out requires the owner's explicit approval, given after seeing the message count, the recipients, the schedule and the sending account. This sending gate is part of the grow-pipeline skill, which builds prospect lists and outreach within Anthropic's Small Business plugin.